**`client.beta.organization.workspaces.update()`**

`workspaces.update()` edits an existing workspace in a Claude Console organization: its name, its display color, or its tags (your own metadata). It is an Admin API call in the Anthropic Python SDK (`anthropic>=1.1.0`) and needs an admin credential. Tags you pass are merged with those already present, and a tag set to `None` is removed. Starting from `{"team": "research", "cost-center": "4711"}`, this call adds `env`, drops `cost-center`, and leaves `team` in place.

```python
workspace = client.beta.organization.workspaces.update(
    workspace.id, tags={"env": "sandbox", "cost-center": None}
)
print(workspace.tags)
# {'env': 'sandbox', 'team': 'research'}
```